**Re-sync, Sync All and Re-provision after a OneLogin mapping change**

Re-sync or Sync All, found in the Provisioning tab of the Claude app in OneLogin, is the option to run after an attribute mapping changes. A full restart of the provisioning cycle is required because an incremental sync will not update existing records. For individual people, Re-provision is available under Users → [User] → Applications on the Claude app. When the re-sync doesn't appear to trigger, removing and re-assigning the affected people from the app is the workaround. These steps concern Enterprise plans and Console organizations using SCIM provisioning.